**`configs.zoom.enabled` versus `enable_zoom`**

`configs.zoom.enabled` controls zoom in the `computer_toolset_20260801` computer toolset of the Claude API's beta Messages API. The single `computer_20251124` tool handles zoom differently, through a top-level `enable_zoom` field. In the toolset, zoom is enabled by default, and `enable_zoom` is not one of the entry's fields. This toolset entry turns zoom off:

```json
{
  "type": "computer_toolset_20260801",
  "configs": {
    "zoom": { "enabled": false }
  }
}
```